**I set the keep value to 0 in `.env`. Can I stop the Compose stack right away?**

*Redeploying the old release of self-hosted Claude Managed Agents on Docker Compose. Idle cleanup is disabled with `CMA_SANDBOX_WORKSPACE_KEEP=0`, so am I ready to shut down?*

Two things come before stopping the new stack. First, clear the variable from your terminal, since a value exported there takes precedence over the `0` in `.env`:

```bash
unset CMA_SANDBOX_WORKSPACE_KEEP
```

Second, give idle sandboxes time to save their memory store files. Find `CMA_SANDBOX_MAX_IDLE` in the new release's `.env` and wait for that long plus 1 minute. With default settings, the total wait is 2 minutes. After that, go ahead and stop the stack.